To find out whether a Claude Managed Agents (beta) tool call was allowed, denied or held for approval, an application reads one field on the call. A Go or C# developer looks for the capitalized name `EvaluatedPermission`. A PHP or Java developer looks for `evaluatedPermission`, with a lowercase first letter. Both spellings refer to the field named `evaluated_permission`, whose value is `allow`, `ask` or `deny`.